**Why does everything about Claude Managed Agents in my Anthropic SDK have "beta" in the name? Did I install a wrong build?**

Those names are expected. Managed Agents support in the Anthropic SDKs is beta, and the bindings are named that way: you will see `BetaManagedAgents`, `beta.agents` and `beta.sessions`, or the equivalent namespace for your language.

The beta support covers the `/v1/agents`, `/v1/sessions` and `/v1/environments` endpoints along with related resources. When you need a specific class, method, namespace or field, search your language's SDK repository for those same names. The exact spelling depends on the language. Go, for example, capitalizes the path as `client.Beta.Agents`.